**From `medium` to `high`: which Claude Code users were affected**

A Pro or Max subscriber using Sonnet 4.6 or Opus 4.6 in Claude Code started at `medium` effort by default until April 22, 2026. On that date the starting value was raised to `high` for those plans on those models. The release that changed this default effort level was Claude Code 2.1.117.